**Timeline of a Slack bridge, from setup to first revision**

This sequence follows the Slack × Claude Managed Agents quickstart, located in `managed-agents/slack` of the anthropics/claude-quickstarts repository.

**Before provisioning.** The project's CLAUDE.md has Claude read `skill.md` and take the user through it one step at a time. Besides the ordered checklist and a debugging table, `skill.md` records the known gotchas: scope vs event-subscription, `xoxb` vs `xapp`, workspace-scoped webhooks and retrieve-then-filter.

**At login.** Credentials for the `ant` command-line tool come from `ant auth login` or from an exported `ANTHROPIC_API_KEY`. `ant apply` does not read `.env`.

**On the first apply.** With ant 2.0 or later, provisioning is one command, run from the quickstart directory:

```bash
ant apply --yes agents environments
```

Two files go in, `agents/slack-assistant.md` and `environments/slack-assistant.yaml`, and an agent and an environment are created. `claude-lock.json` receives their IDs, and `src/resources.ts` reads them from there.

**When the server starts.** The command is `bun run dev`.

**At the first revision.** A change to the agent means editing `agents/slack-assistant.md` and running the bare form of the command, which publishes the edit as a new agent version:

```bash
ant apply --yes
```

A change to the session side is made in `src/agent.ts`.

**On later provisioning runs.** Repeating the provisioning command pushes file edits onto the same agent and environment whose IDs were recorded earlier.